**Q: If I hook Runway Ads up to our ad accounts, it'll start publishing whatever it makes automatically, right?**

No. Nothing goes live in Runway Ads until the brand's team approves it. Before that step, Claude reads the performance data and the existing creative to work out which hooks, formats and messages are working, and it makes new variants grounded in those findings. After approval, each published ad is measured. Anthropic's case study on Runway says this loop means the more ads a brand runs, the better the agent knows what works.